On busy mornings, a moving company's dispatch assistant misbehaves. Claude asks to email three crew leads in a single turn, and the approval function, which records decisions in one shared map and prompts the dispatcher on one screen, garbles its prompts. In tests with one email at a time, nothing went wrong.

The assistant is written in Go on the Claude API SDK's beta tool runner (`BetaToolRunner`, `toolrunner` package). In that runner, handlers for one turn run concurrently. An approval gate inside a handler, like this one, can therefore be called in parallel:

```go
if !approved(input.To) {
    return anthropic.BetaToolResultBlockParamContentUnion{}, fmt.Errorf("denied by the user: %s", input.To)
}
```

The gate is in the right place, since the loop around the runner cannot deny a call. What needs rewriting is `approved` itself: its shared map and its prompt must be made safe for simultaneous callers.